Stuck near 70% accuracy, a freelance developer named Ines inherited notes suggesting that turning the randomness dial up or down would fix her client's ticket sorter. Her prompt contains only category definitions.

Recorded results in the Claude Cookbook classification guide point elsewhere. Its run with Promptfoo, an open-source prompt testing toolkit, used the older `claude-haiku-4-5` at five `temperature` (sampling randomness) values. The simple prompt stayed around 70% at every one, indicating that without RAG or chain-of-thought reasoning the model relied mainly on the category definitions. RAG, which adds retrieved similar tickets as examples, scored about 89–94% without chain-of-thought: 94.12% at T=0.0 and 89.71% at T=0.8.

Ines should therefore add retrieved examples. Adjusting the dial is also unavailable on current Claude models, which do not accept `temperature`.